Ingrid's warehouse MCP server publishes skills and also emits events when stock changes. In the MCP Inspector web client she can browse the skills, but she finds no place to subscribe to the stock events, even though her server declares both extensions.

The two tabs have different conditions. **Skills**, where she browses and fetches the server's skills, appears when the server declares the Skills extension (SEP-2640), in either protocol era, legacy or modern. **Events**, where she would subscribe to the server's event types and watch occurrences arrive, needs two things together: a server that declares the Events extension and a modern-era connection. On a legacy-era connection, Ingrid gets Skills without Events. She needs to connect in the modern era to see the Events tab.